A news summarizer built on the Claude API is being tuned for speed, and its developer asks how many times each setup must run through the eval before he can trust it. Repeating everything three times would drain the budget.

In a measured latency search, only each chosen result and the baseline (the current setup) need three full passes, the final re-run included. A full pass covers the whole eval, less any tasks set aside. The passes that remove each kept change once count for every configuration they run, so they contribute to the three.

Two labels cover whatever has fewer. Other configurations can stay at one pass, marked indicative. A chosen result short of three full passes is reported as provisional. His fastest result has only two passes when the work is called off, so the report marks it provisional.